**Where does `managed-mcp.json` go? And does WSL use the Windows location?**

WSL uses the Linux path, not the Windows one. Claude Code looks for `managed-mcp.json`, the administrator's file that deploys a fixed set of MCP (Model Context Protocol) servers, at one path per platform:

| Platform | Path |
| :- | :- |
| macOS | `/Library/Application Support/ClaudeCode/managed-mcp.json` |
| Linux and WSL | `/etc/claude-code/managed-mcp.json` |
| Windows | `C:\Program Files\ClaudeCode\managed-mcp.json` |

The directory name differs by platform: it is `ClaudeCode` on macOS and Windows, and `claude-code` on Linux and WSL. These are system paths, so whatever process places the file needs administrator privileges.